An IT lead at a freight company has a mixed wish list for Claude Desktop: offer an in-house tool, restrict everything else, and shut local add-ons off entirely on a few shared warehouse computers. She assumes she must pick one approach.

Team and Enterprise organizations manage desktop extensions (local MCP servers packaged as `.mcpb` files) with up to four controls that can be used together:

- **Upload**: members can install the organization's extension from the directory in Claude Desktop.
- **Allowlist**: members can install the extensions on the list.
- **Block all** (Enterprise, beta): extensions stop working for accounts in the organization.
- **Device keys**: set on a computer by an IT administrator.

She can upload the tool, add it to the allowlist, turn the allowlist on, and have device keys set on the warehouse machines. Each control has limits, and the allowlist alone shouldn't be relied on to control what runs on a computer.